**Stored secrets and short-lived tokens in Claude Console administration**

Administering a Claude Console organization (`platform.claude.com`) from code means presenting one of two credentials, each of which reaches the whole organization. One is the Console Admin API key. The other is an access token that carries the `org:admin` scope. Both presuppose an organization: an individual Console account has no way to create an Admin API key, and its owner must set up an organization before using the Admin API, the interface for managing members, invites, and workspaces.

Two properties separate the credentials. The first is how they last. A key is a secret that you store and reuse, while a token is short-lived. The second is whom they represent. A key belongs to the organization and to no particular person. A token acts as someone, either a person or a service account.

These properties line up with the usual callers. An engineer typing commands at a terminal is a person, so a token suits that work. An automated job suits a token as well, provided that the platform it runs on has an identity provider. When the job has no identity provider, a Console Admin API key is the fit. The key is also the answer for any tool that accepts nothing except a key.

The task can override the caller's preference. Service accounts and federation are managed only with an `org:admin` token. A script that maintains an organization's service accounts therefore can't run on a Console Admin API key, however convenient a stored secret would be for it.